**Picking a Claude Code model for small or routine jobs**

Renaming a variable, adding a log line, explaining a regex, generating boilerplate, or running a script many times over is quick mechanical work. In Claude Code it goes to Haiku, the cheapest and fastest option, which also handles quick lookups and simple edits. A task that is lighter and well scoped fits Sonnet, which combines speed, capability, and cost efficiency. Use `/model` to switch and to see current versions, which change over time.